*From an IT manager:* We flipped on Skill scanning in Claude Enterprise last month. Can I report that every custom Agent Skill we have is now covered?

**Answer:** No. Automated scanning in Claude Enterprise applies to custom Skills that members upload or edit in claude.ai or Claude Cowork after you enable it, and it leaves three gaps:

1. Skills uploaded through the Claude API's Skills API (`/v1/skills`), including uploads made from the Claude Console, aren't scanned.
2. Skills that were already in your organization when scanning was turned on aren't covered.
3. Organizations with certain data handling configurations, such as customer-managed encryption keys (CMEK), zero data retention (ZDR), or HIPAA readiness, fall outside scanning.

Your report should list these exclusions. Scanning also doesn't replace the manual review checklist.